Hannah's tutoring platform keeps a record in Claude Platform for each of its end users. Her Go code read a `relationship` value from those records, and she is planning an upgrade from an August 2026 SDK release.

The records are user profiles, which were in beta during three September releases of the Anthropic Go SDK that affect her:

- 1.69.0 (2026-09-01) added `external_user_onboarded_at` and removed `relationship` in favor of `access_type`.
- 1.72.0 (2026-09-10) added the `user-profiles-2026-09-04` beta value and `external_user_details`.
- 1.73.0 (2026-09-15) added a `workspace_id` parameter to the user profiles methods.

The removal is the change that requires an edit, so Hannah moves her logic from `relationship` to `access_type` when she reaches 1.69.0 or later. To pass a workspace ID to the user profiles methods she needs at least 1.73.0. User Profiles later became generally available in version 1.83.0 (2026-10-20).